**Q: I do link building for clients. How much link data does the Ubersuggest plugin give me inside Claude, and can it suggest where to look for new links?**

Its Claude marketplace listing covers both existing links and prospects. For backlinks, which are links from other sites to a given site, the Ubersuggest plugin provides backlink data and referring-domain data (the domains those links come from), anchor texts (the clickable wording of the links) and backlink overview metrics. For prospecting, it offers backlink opportunities drawn from competitors. The plugin's tools include `backlinks`, `backlinks_overview`, `linking_domains`, `anchor_texts` and `backlink_opportunity`. Data access follows the limits of the Ubersuggest plan on the account you connect.